"I sent the request, so why did nothing move on screen?" asks a developer building a helper that renames layers in a desktop map-drawing program. He had assumed that Anthropic would start a desktop somewhere and perform the clicks.

Computer use, the Claude Platform feature for working a desktop through screenshots, mouse and keyboard, is a client-side tool. His application provides the environment and executes each action that Claude requests. Anthropic processes the screenshots and action requests in real time, but it does not host the environment and does not retain the data.

His missing piece is therefore a loop of his own. He runs the map program in a sandbox, such as a dedicated virtual machine or a container with minimal privileges, reads each `tool_use` block from Claude, performs the action in the sandbox, and sends back a `tool_result`.